**Isn't reading a few answers enough to tell whether my RAG system is good?**

*I ask Claude ten questions, the answers feel right, I ship. What would a proper test even look like?*

Judging by feel is what the Claude Cookbook RAG guide (July 2, 2024) calls "vibes"-based evals, and its evaluation suite is built to go beyond them. For Retrieval Augmented Generation (RAG), where Claude answers by drawing on your documents, the guide measures two things independently of each other: the retrieval pipeline and the end-to-end performance of the system. You get separate results for each instead of a single impression. These evaluations mirror a production system, so they can take a while to run.